A limit of 250 characters per skill description was introduced on March 27, 2026 to cut how much context the descriptions consumed. The cap came with Claude Code 2.1.86 and applied to the `/skills` listing. Someone looking for a particular skill also gained a predictable order in that release, because the menu opened by `/skills` began sorting its entries alphabetically.